# Worked Example: Reading the Response After Revoking a Claude API Key

An administrator retires a key named "Developer Key" by calling the Claude API endpoint `POST /v1/organizations/api_keys/{api_key_id}/revoke`. The call is irreversible, and the administrator wants a one-line note of which key it affected.

On success the endpoint returns status 200 with an `APIKey` object. Anthropic's example of that object looks like this:

```json
{
  "id": "apikey_01BcDeFgHjKmNpQrStUvWxYz",
  "created_at": "2024-10-30T23:58:27.427722Z",
  "created_by": {
    "id": "user_01WxYzAbCdEfGhJkMnPqRsTu",
    "type": "user"
  },
  "expires_at": "2024-10-30T23:58:27.427722Z",
  "key_type": "user",
  "name": "Developer Key",
  "partial_key_hint": "sk-ant-api03-R2D...igAA",
  "principal": {
    "type": "user_actor",
    "user_id": "user_01WxYzAbCdEfGhJkMnPqRsTu"
  },
  "scope": {
    "type": "workspace",
    "workspace_id": "wrkspc_01AbCdEfGhJkLmNpQrStUvWx"
  },
  "status": "active",
  "type": "api_key"
}
```

Eight of the eleven fields are simple values: `id`, `created_at`, `expires_at`, `key_type`, `name`, `partial_key_hint`, `status` and `type`, the last being `"api_key"`. The other three are objects. Under `created_by` are an `id` and the `type` `"user"`. Under `principal` are the `type` `"user_actor"` and a `user_id`. Under `scope` are the `type` `"workspace"` and a `workspace_id`.

With the body stored in `key.json`, the administrator builds the note from four values:

```bash
jq -r '[.id, .name, .principal.user_id, .scope.workspace_id] | join(" ")' key.json
```

One detail of the sample needs care. It shows `"status": "active"`, but revoking a key makes its `status` become `archived`, and the Claude API refuses requests that use the key. That change is permanent.